**New to Claude Code plugins here. One of mine shows up every time I start a session, but I never installed it. How?**

It is probably a skills-directory plugin. Your personal skills directory is `~/.claude/skills/`, and any folder in it that holds a `.claude-plugin/plugin.json` file (the manifest that names a plugin) counts as one. Claude Code picks up each of these folders at session start. You don't pass a flag, and there is no install step.

So look for a path like `~/.claude/skills/<name>/.claude-plugin/plugin.json`. The `claude plugin init` command scaffolds plugins of this kind, which may be where yours came from.

One exception exists: an administrator can block skills-directory plugins, and in that case Claude Code doesn't load them.